`TOOLS`, the array passed as `tools` in the sample Python SDK agent loop for Claude's computer use, declares the computer use toolset and nothing else:

```python
TOOLS = [{"type": "computer_toolset_20260801"}]

tool_results = process_tool_calls(response)
if not tool_results:
    return messages
```

The rest of the sample relies on that. Its `process_tool_calls` helper answers only calls to computer use member tools, and a turn with no answered calls counts as complete. Adding the bash tool or the text editor tool to the array means their `tool_use` blocks must be dispatched in the same pass as the computer calls.